A report-writing tool built on the Claude API drafts long market analyses. Each draft takes about 4 minutes to generate, and the user typically asks for a revision 2 minutes after it finishes. The developer expected those revisions to reuse the stored prompt prefix, yet they keep missing the cache.

The cause is how Claude's prompt caching counts time. An entry's lifetime (its TTL) runs from the start of the request that writes or reads it, so generation time is spent out of the same allowance. After a 4-minute generation, a 5-minute entry has only about 1 minute left for the next request to begin. These revisions start 6 minutes after the draft request began, which is too late.

Measured start to start, that gap falls in the 5-60 minute range, where the 1-hour TTL generally fits:

```json
"cache_control": {"type": "ephemeral", "ttl": "1h"}
```